When several Claude requests need the same file, a single upload is enough: each later request points to the file with a `file_id`. When a skill or the code execution tool produces a file, that output can be downloaded. Both jobs are done through the Claude Platform Files API.